**My script overwrites both image digests in `.env` with the new MCP tunnel release's values. A teammate says that's wrong because of our forward proxy CA. Who's right?**

Your teammate, if you added that CA to the images. In a Claude Enterprise MCP tunnel upgrade, images customized with a forward proxy's CA must be rebuilt on the new release, and you pin the digests of those rebuilds.

Then handle `PROXY_IMAGE` and `TUNNEL_CLIENT_IMAGE` in the Docker Compose `.env` one at a time. An image you just rebuilt and pinned stays as it is. Any other image gets the new release's verified digest. Change the script so that it skips your pinned rebuilds.